Being on Claude Enterprise gives access to the beta Claude Tag API, but not every such organization can create or edit the rules that allow or block hosts in a Bundle. Storing data outside the US is one condition that puts adding and updating these domain entries out of reach. Such customers fall among the organizations with restricted changes.